A developer named Tomasz is building a desktop viewer for tutoring sessions on Debian. On his Mac project, the Zoom library drew the participants' video for him, and he keeps searching the Linux library for the equivalent call without finding one.

He will not find it. According to the video-sdk/linux skill in the partner-built Zoom plugin (Anthropic's knowledge-work-plugins repository), the Zoom Video SDK for Linux has no Canvas API. On Windows and Mac, the Canvas API provides video rendered by the SDK itself. On Linux, the Raw Data Pipe is the only option, and the developer must implement the rendering. For Tomasz this means taking the raw video, which arrives as YUV420 frames, and drawing it in his own code. The skill names Qt, GTK, SDL2 and OpenGL as the UI integration choices on Linux, and it covers the difference in `concepts/raw-data-vs-canvas.md`.